**Which environment variables does a Zoom Meeting SDK integration in Unreal use?**

The Unreal Meeting SDK environment variables reference in the partner-built Zoom plugin, kept in the GitHub repository anthropics/knowledge-work-plugins, lists six: `ZOOM_SDK_KEY`, `ZOOM_SDK_SECRET`, `ZOOM_MEETING_NUMBER`, `ZOOM_MEETING_PASSWORD`, `ZOOM_ROLE` and `ZOOM_ZAK`.

Three are always required: the key (the SDK signing identity), the secret (the server-side signing secret) and the role (the signature role, `0` for attendee or `1` for host). The other three depend on the situation. The meeting number identifies the meeting when you join or start one, the password is the passcode and is conditional, and `ZOOM_ZAK` is the host authorization token used when starting a meeting as host.